**Is there any way to shorten a long Claude conversation and still keep the reasoning in the recent turns?**

Yes, with on-demand compaction, which the Claude API's `compact-2026-09-04` beta enables. Under preserved thinking, each replayed `thinking` block is verified against the conversation that preceded it. When the turns you retain sit behind an on-demand compaction block, their thinking verifies.

Without that beta, the thinking in turns that survive a client-side sliding window or a keep-tail compaction (older turns removed, newest kept verbatim) cannot verify, however faithfully you copy those turns.

One condition applies if your current design is a sliding window. Adding the beta is not sufficient while the window merely discards the oldest turns: it has to summarize them as well.